`guest_policy` is an optional field of the `ccr_agent_created` activity in the Claude API's compliance feed (GET `/v1/compliance/activities`). It says whether the new Claude Code agent responds in Slack channels that include guest users and in Slack Connect channels shared with other organizations. The values are "allow", "restrict" and "channel", where "channel" means that the agent responds using only that channel's own content and configuration. In Slack Connect channels, "allow" gives at most "channel" access. The field is omitted when the agent inherits the default policy.